According to the close-management skill in Anthropic's finance plugin, manual journal entries and slow reconciliations are two common bottlenecks in a month-end close. The manual journal entry bottleneck arises when recurring entries are prepared by hand each month, and the skill's solution is to automate standard recurring entries in the ERP (enterprise resource planning) system. Slow reconciliations arise from starting from scratch each month, and the skill's solution is to implement continuous or rolling reconciliation.